Out of habit, the developer of a spreadsheet add-in mocks every dependency. Her Claude-powered feature writes a formula, checks it with a calculation tool that changes nothing outside the test sheet, and returns the result. Her draft eval replaces that tool with a fake and compares formula text.

Nothing here calls for a fake. The preferred way to evaluate a Claude app is to run its real entry point, the function, endpoint or script that turns user input into the output that matters, and measure real outcomes. For her, the outcome is whether the cell shows the right value. Stubbing tools is a fallback for flows that cannot be run safely or reproducibly, because tools have real-world side effects or depend on live external state that has since changed. Her tool fits neither case, so it stays live.